Ultipa's MCP (Model Context Protocol) server, listed in the Claude marketplace, includes tools for both monitoring and administration. On the monitoring side it has `get_live_metrics`, `get_metrics_history` and `get_instance_logs`. For administration it has `set_log_level`, for the log level, and `reset_admin_password`, for resetting the admin password.